**Scaling extraction in the Claude Cookbook content policy enforcement pipeline**

Extraction is the step of the Claude Cookbook content policy enforcement pipeline in which Claude reads a piece of content and fills in typed fields defined by an extraction schema. It runs once for every submission, which makes it the step to tune when volume grows. Two measures are recommended for production: place the extraction schema in a cached prompt prefix, and send backfills through the Batch API. The rule engine that follows needs neither, since it never calls a model.